**Q: Querying local sessions at one exact instant**

Need the sessions created at a single timestamp from the Claude Compliance API. Which pair of bounds allows start equal to end?

**A:** Only `created_at.gte` together with `created_at.lte`:

```text
GET /v1/compliance/apps/sessions/local?created_at.gte=2024-03-01T00:00:00Z&created_at.lte=2024-03-01T00:00:00Z
```

With any other pairing on this endpoint, the upper bound (`created_at.lt` or `created_at.lte`) has to be after the lower bound (`created_at.gte` or `created_at.gt`). Break the rule and you get a 400 `invalid_request_error` naming both parameters. With the pair above, for instance, an end earlier than the start returns `created_at.lte must be at or after created_at.gte.` Fix it by sending a later upper bound or by omitting one of the two bounds.